A lawyer who joined an in-house contracts team last week is asked to go through the suggested changes to the team's negotiating positions. He opens the tool and wonders whether he has to supply a file name, a date range or a list of items.

He supplies nothing. In Anthropic's Commercial Counsel plugin (`commercial-legal`, in the anthropics/claude-for-legal repository), the `review-proposals` skill needs no arguments, because it works from the pending proposals file. The whole command is:

```
/commercial-legal:review-proposals
```

The proposals are playbook updates raised by the plugin's playbook-monitor agent. The skill's examples also show a second way for the review to start, in which it follows a notification from that agent:

```
/commercial-legal:review-proposals
(runs automatically after playbook-monitor notifies you)
```